The `cold-start-interview` skill of the `regulatory-legal` plugin in anthropics/claude-for-legal saves the completed practice profile to a config path, creating parent directories as needed:

```
~/.claude/plugins/config/claude-for-legal/regulatory-legal/CLAUDE.md
```

For the structure of that file, the skill tells Claude to use the template at `${CLAUDE_PLUGIN_ROOT}/CLAUDE.md` as the section scaffold. The template supplies the layout, and the finished profile goes to the config path.